**When no position is given, use the cursor**

Your handler may receive a click or a scroll from Claude that names no point on screen. That call is valid: perform it wherever the cursor currently sits.

```json
{ "name": "right_click", "toolset_name": "computer", "input": {} }
```

One parser can serve every kind of click, because each accepts an optional `coordinate: [x, y]` and an optional `text` of modifier keys. The Claude API computer use toolset, `computer_toolset_20260801`, has five such click actions, named `left_click`, `right_click`, `middle_click`, `double_click` and `triple_click`, while the wheel action is `scroll`.